The Disease/Condition Overview is subsection A of the protocol Background in the clinical-trial-protocol skill, part of Anthropic's healthcare plugin, with a target of 50 lines. Claude covers the disease's definition, classification and pathophysiology, then its natural history and progression. Epidemiology follows (prevalence, incidence, demographics, risk factors), then disease burden (mortality, morbidity, quality-of-life impact, economic costs), and finally diagnosis, meaning diagnostic criteria, staging systems and biomarkers.